**Level 7: Integration Testing**

Integration Testing is Level 7 in the slash command testing levels set out by the testing-strategies reference of the command-development skill, part of the plugin-dev plugin in anthropics/claude-plugins-official. At this level a Claude Code slash command is examined in context. The checks are that commands work with other plugin components, that commands interact correctly with each other, that state management holds across invocations, and that workflow commands execute in sequence.